A backend engineer suggests porting a pattern from his favorite third-party framework into the Claude Cookbooks and asks himself what kind of answer might come back.

The review-issue command in anthropics/claude-cookbooks (`.claude/commands/review-issue.md`) sets two paths for cookbook proposals. If a proposal is promising, Claude's draft expresses interest and asks clarifying questions if needed. If it isn't a fit, the draft politely explains why and redirects to appropriate resources. The command's example redirect addresses a case like his: "While [topic] is interesting, we focus on showcasing Claude's native API capabilities. We'd encourage you to think about what specific Claude features you want to demonstrate rather than translating patterns from external frameworks." By that wording, the thing for him to work out is which specific Claude features his notebook would demonstrate.